**What `SYSTEM_PROMPT_DYNAMIC_BOUNDARY` is for**

`SYSTEM_PROMPT_DYNAMIC_BOUNDARY`, a marker in the TypeScript Claude Agent SDK, divides a custom system prompt into a static part and a per-request part. It suits prompts that mix instructions identical on every request with context that changes each time, such as the customer or ticket an agent is handling. Without the split, both parts form one string. Any change to the per-request text then changes the whole system prompt, and the static instructions miss the prompt cache along with it. The marker goes into an array-form `systemPrompt`, which the Python SDK doesn't offer.